**Error text says `requires data sharing`. Claude Opus 5.6, Agent Platform. What is this?**

That message comes with a 403 error, and it means data sharing isn't turned on for the model yet. On Claude Models on Google Cloud (Google managed), requests to Claude Opus 5.6 (`claude-opus-5-6`) keep returning this 403 until you turn the setting on.

One group is exempt: projects approved to use Claude Opus 5.6 with zero data retention don't have to turn it on.

Know what the setting does first. Data sharing gives Anthropic access to the prompts you send to Claude Opus 5.6 and to the model's responses. If you need zero data retention, keep it off and contact your Google Cloud or Anthropic account team.